**Briefing: scope and starting points of the `zoom-meeting-sdk-windows` skill**

*What it is.* The skill is one part of the partner-built Zoom plugin for Claude, published in Anthropic's `knowledge-work-plugins` repository. It documents the Zoom Meeting SDK for Windows, the native C++ SDK used to embed meetings in desktop applications, build custom UIs with raw video and audio data, and run headless bots.

*Version baseline.* Zoom Windows Meeting SDK v6.7.2.26830 is the release on which all of the skill's documents rest. The skill warns that API behavior, error codes and the set of required callback methods may not be the same in other versions.

*Working on another release.* A team using a different SDK version is advised to check the required methods in the header files themselves, with this command:

```bash
grep "= 0" SDK/x64/h/*.h
```

*Where to begin reading.* The skill singles out its SDK Architecture Pattern document, found at `concepts/sdk-architecture-pattern.md`, as the quickest route to understanding how the Windows Meeting SDK fits together. Its instruction is direct: "Read it first if you are debugging custom UI or event flow issues."

*Operational aid.* For preflight checks and debugging, the skill includes `RUNBOOK.md`, a checklist described as taking 5 minutes.

*Example.* A developer debugging event flow on a release other than v6.7.2.26830 would read the architecture document first, run the `grep` command to confirm the required methods, and could use `RUNBOOK.md` as a debugging checklist.